**Is there a way to get Resy inside Claude, or is it only a separate thing?**

Yes, Resy has its own listing on the Claude marketplace, where it appears among the plugins at claude.com/marketplace/plugins/resy. The listing carries the tagline "Find and book restaurants instantly" and offers an "Add to Claude" button, which opens in a new tab. Resy's description there says the plugin is for discovering restaurants and booking reservations across the United States, so adding it is the route for someone who wants to handle restaurant reservations through Claude.